**I'm using `anthropic_beta_rbac_roles` in the Anthropic Terraform provider. If I set `max_items` to 0, I get an empty list back, right?**

No, 0 does the opposite. In the `anthropic_beta_rbac_roles` data source, `max_items` is a Number that sets the maximum number of items to fetch, and when it is unset or 0, all items are fetched. To cap the result, give it the limit you want:

```terraform
data "anthropic_beta_rbac_roles" "example" {
  max_items = 10
}
```

That block fetches at most 10 RBAC Roles into the read-only `items` list. `max_items` is the data source's only optional argument, so leaving the block empty is valid and fetches every role.